**`signature` travels with an empty `thinking` block**

The `signature` field of a Claude API `thinking` block is returned along with the block, even if the block's `thinking` text is an empty string. A request that delivers a tool result lists the original user message first, the unchanged assistant message second, and a user message with the `tool_result` third.

```json
{
  "messages": [
    { "role": "user", "content": "What's the weather in Paris?" },
    { "role": "assistant", "content": [
      { "type": "thinking", "thinking": "", "signature": "EqMBCkYICxIM..." },
      { "type": "tool_use", "id": "toolu_01CswdEQBMshySk6Y9DFKrfq",
        "name": "get_weather", "input": { "location": "Paris" } }
    ] },
    { "role": "user", "content": [
      { "type": "tool_result", "tool_use_id": "toolu_01CswdEQBMshySk6Y9DFKrfq",
        "content": "20°C, sunny" }
    ] }
  ]
}
```